A fractional CFO keeps ledger data in NetSuite, backup documents in Google Drive and board models in Excel, and isn't sure which link to Claude Cowork handles which job. Three connectors, each set up under Customize → Connectors, divide the work.

The NetSuite connector pulls GL detail, AP aging and trial balances directly from the system of record. The Google Drive connector reads and writes spreadsheets, generates slides and pulls supporting docs from Drive. The Microsoft 365 connector builds and edits Excel models with working formulas, and it drafts Word memos and PowerPoint decks.

For a trial balance, then, he connects NetSuite. For an Excel model whose formulas work, or a Word memo, he connects Microsoft 365. He controls the permissions and access.